# Questions about headers and credentials when archiving a Managed Agents agent on Bedrock

The questions below concern the beta Archive Agent endpoint of Claude Managed Agents on Amazon Bedrock, `POST /anthropic/v1/agents/{agent_id}/archive`.

**Which Anthropic headers does the endpoint accept?**
It accepts `anthropic-version`, whose value is a string, and `anthropic-beta`, whose value is an array of `AnthropicBeta` entries. Neither header is required.

**What values does Anthropic's example request put in them?**
The version is `2026-10-21` and the beta value is `managed-agents-2026-04-01`:

```bash
-H 'anthropic-version: 2026-10-21' \
-H 'anthropic-beta: managed-agents-2026-04-01'
```

**How does the example authenticate?**
The curl example signs the call with AWS credentials, using AWS Signature Version 4. Three options do the work:

```bash
--aws-sigv4 "aws:amz:$AWS_REGION:bedrock" \
--user "$AWS_ACCESS_KEY_ID:$AWS_SECRET_ACCESS_KEY" \
-H "x-amz-security-token: $AWS_SESSION_TOKEN"
```

The first option names the region and ends in `bedrock`. The second joins the access key ID and the secret access key with a colon. The third passes the session token as a header.

**Does AWS identity appear in the response too?**
Yes. The example agent object has a `created_by` field that points to an AWS IAM role by its ARN (Amazon Resource Name). The field is an object with three members, a `type` of `role_actor`, an `arn` and a `role_id`:

```json
"created_by": {
  "arn": "arn:aws:iam::111122223333:role/ExampleRole",
  "role_id": "AROAEXAMPLEID",
  "type": "role_actor"
}
```